**Setting up a visual asset audit in Claude Cowork**

A Claude Cowork project can audit visual assets once it is pointed at the folder that holds three things: the brand-guidelines PDF, the legal sheet, and the asset exports as PNG or JPEG files. Using Claude Opus 5.5, Claude reads the guide and the legal sheet, then checks every asset in the folder against them. It looks for problems such as off-brand colors, outdated logos and missing legal copy.